Every spring, the platform engineer at a ski-resort booking site creates new encryption keys and points each service at them. She wants to add the workspace behind the trip-planning assistant to that yearly routine.

A customer-managed encryption key (CMEK) on Claude Platform on AWS doesn't fit a swap-in-a-new-key routine. After an AWS KMS key is attached to a workspace, that key stays: it can't be removed from the workspace, and another key can't replace it.

A second lasting change comes with it. Attaching the key turns on Access Transparency for the workspace unless it is already on, and Access Transparency can't be turned off afterwards. She should therefore treat the key she selects on the Claude Console's Data retention page as that workspace's key for good, and leave the workspace out of the yearly replacement list.